**Who presents the Claude Code on Google Cloud cost and ROI webinar, and is it a recording?**

It is a recording. The on-demand webinar "How to control costs and show ROI for Claude Code on Google Cloud" is a pre-recorded event, a rebroadcast of a session held on 1 September. Two featured speakers present it, one from each company involved. Roy Arsan works in Applied AI at Anthropic, and Ivan Nardini is a Developer Relations Engineer (AI/ML) at Google Cloud. The listing for the rebroadcast also said that Anthropic team members would be in the chat live to answer questions.